**`grep "request completed"` after a test call**

`grep "request completed"` narrows a Claude Enterprise MCP tunnel's proxy log to finished requests. Run it within 2 minutes of a test tool call. On Helm:

```bash
kubectl -n mcp-tunnel logs -l app.kubernetes.io/component=gateway \
  -c mcp-proxy --prefix --tail=-1 --since=2m | grep "request completed"
```

Pick out the line whose `request_host` matches the connector's hostname. Where several clusters or hosts run the tunnel, read each one's log and repeat the call until all show a new line, unless your procedure names the install to test. Research preview tunnels need release 3.0.0 or later.